Before submitting a workshop timer app for his colleagues to try inside Zoom, Kofi, a designer who also writes frontend code, wants a checklist of the web addresses that Zoom has to be told about. His page lives on his own domain, pulls fonts from an outside host, and calls one outside API straight from the browser.

The Zoom client only loads URLs from domains in a Zoom App's domain allowlist. The Zoom Apps architecture guide in the Zoom plugin's zoom-apps-sdk skill lists the required domains:

- the app's own domain (for example, `yourdomain.com`)
- `appssdk.zoom.us`, if the CDN is used
- any CDN domains serving fonts, CSS or images
- any API domains that the frontend calls directly

Kofi lists his app domain, the font host and the API host, and adds `appssdk.zoom.us` if he uses the CDN.